An Internal Server error reading `/lookup/v1/indexes POST 5005` in ELK logs usually accompanies one particular Zoom OAuth failure, in which the lookup service may be down. The Zoom plugin's `oauth-errors.md` file advises asking the DNS lookup service provider to confirm the server's status, or else getting support from Zoom. The failure is reported as "Creating authorization code error." under code 4732.